**Following model changes during a session**

To keep track of the model as it changes partway through a Claude Code session, attach a hook (a handler that runs automatically at a lifecycle event) to the event that fires once the model has changed. That event is `PostModelSwitch`. In place of a `model` field, its JSON input has `from_model` and `to_model`, the same pair given to `PreModelSwitch` hooks ahead of a requested switch. The per-session `SessionStart` event differs: its hooks may be given a `model` field.